Hunting through the Claude Console, a developer of a screenplay-feedback tool wants to be sure that no switch was missed that would let Anthropic staff read flagged scripts. The workspace already writes its safety data to the company's own bucket under Enterprise Frontier Safeguards (EFS), the beta Zero Data Retention offering for eligible organizations.

No extra step is needed. The relevant setting is Anthropic Human Review, and with EFS it is always off. Automated safety monitoring still checks the traffic, without any person seeing content at that step, and people at the developer's own organization review Safety Cases.

The picture differs for the company's second workspace, which stays on Anthropic-managed storage and so isn't on EFS. There, if Anthropic Human Review is on, a small, specialized team at Anthropic can review what automated safety monitoring finds. On Claude Platform it can be turned off, and a change takes up to 2 hours to apply.